Code switched on at compile time can still reach deployments whenever one shipped or supported build turns it on. A single build of that kind is enough to bring the code into scope, and the variant is noted against the path just as a required configuration option would be. This treatment of optional builds is part of step 1 of the Early Reachability Audit, the second attack-surface-analysis stage in the Claude Security plugin.